Permission for Anthropic to encrypt and decrypt with a customer's AWS KMS key is tied to one Anthropic organization ID. In the key policy for Claude customer-managed encryption keys (CMEK), that tie is a condition that has to stay, because a policy without it fails verification:

```json
"Action": ["kms:Encrypt", "kms:Decrypt"],
"Resource": "*",
"Condition": {
  "StringEquals": {
    "kms:EncryptionContext:anthropic:org_uuid": ["<ORGANIZATION_UUID>"]
  }
}
```

These lines belong to an `Allow` statement whose principal is `arn:aws:iam::915198916910:role/anthropic-cmek-client-us` and whose Sid is `AllowAnthropicCMEKCrypto`.